**Q: I came across something called lead-triage in one of Anthropic's repos. What is it for?**

A: It is a skill, a set of written instructions for Claude, in Anthropic's small-business plugin in the GitHub repository anthropics/knowledge-work-plugins. Version 0.1.1 of lead-triage works on inbound leads stored in HubSpot. It scores them by engagement signals, company fit and urgency markers, then ranks the ones worth a call today and attaches talking points. From there it drafts follow-up emails and proposes calendar times for the owner to book. The skill tells Claude never to send or book anything without the owner's approval.